# Four mistaken assumptions about rejected federation tokens

Workload Identity Federation lets a workload call the Claude API by exchanging a JWT from its identity provider for a short-lived Anthropic token. A federation rule states which JWTs qualify. The following beliefs lead developers astray when an exchange is denied.

**"More verbose logging of the response will reveal the cause."** It will not. A denied assertion yields `401` `authentication_error` with the message `Authentication failed` every time, and the opacity is intentional. Anthropic writes the deny reason to the authentication history in the Claude Console. A `sub` claim that fails the rule's subject check, for instance, appears there as `match_subject_prefix`.

**"A field named `subject_prefix` always matches prefixes."** Only a trailing `*` makes it a prefix match. A rule value of `team-a/*` accepts the subject `team-a/builder`, while a value of `team-a/` accepts only the subject `team-a/`. The comparison is also case-sensitive, so `Team-A/builder` fails against `team-a/*`.

**"A matching subject is sufficient."** A rule can also carry a `claims` map. Every key in that map is compared with the JWT claim of the same name at the top level of the payload, so each entry has to be checked when a token with the right `sub` is refused.

**"A freshly issued token cannot have a time problem."** Three claims are involved. `exp` must still be ahead, and both `nbf` and `iat` must already have passed, with 30 seconds of skew tolerated. If the clock on the workload host has drifted, Anthropic rejects the token even though its signature and other claims are valid.